**Why Claude Code may refuse an artifact**

In an organization that requires approval for every new artifact, Claude Code 2.1.327 (November 17, 2026) introduced two cases of refusal. A session where no one can be asked turned down a new artifact immediately and showed no permission prompt, and an artifact created or allowed only by a plugin could be rejected. A third case applied when settings switch Artifacts off: even sessions that were already running started getting refusals from the Artifact tool.